**Q: I read that Visa's angle on Anthropic's commerce blueprint is about merchants keeping control. Is that right?**

Yes. In its testimonial about the blueprint, Anthropic's kit for building shopping and merchant agents on Claude, Visa said: "Merchants are telling us they want more control over how AI engages their customers." Visa described its collaboration with Anthropic as bringing together the intelligence of Claude with the trust, security and global reach of the Visa network. The aim, in Visa's words, is to let merchants deliver better customer experiences "while maintaining the relationships that drive their businesses forward." Visa also said that AI will fundamentally reshape commerce but that trust must remain at the center of every transaction.